Imagine that Anthropic withdraws its zero data retention (ZDR) approval for a company months after a platform began routing that company's Claude API requests through a ZDR workspace. Those requests raise no error for being in the wrong workspace. To catch the change, the platform runs a recurring check across all of its end customers (its customers who applied to Anthropic for ZDR), reading `data_retention_exemption` in each user profile. A status that has stopped being `active` means the requests go back to the workspace that has 30-day retention.